**Q: My Claude Science report crashed on a null `distinct_session_count`. I assumed null just meant zero sessions, so can I swap in 0?**

Don't treat it as zero. In the Claude Enterprise Admin API (Enterprise plans only), `distinct_session_count` is the number of distinct Claude Science sessions. It belongs to the `science_metrics` object returned by:

```
GET /v1/organizations/analytics/users
```

The field is null on aggregated rows where a distinct count can't be computed. A null therefore tells you that the number is unavailable for that row, which is different from saying that no sessions happened. Have your script handle the null explicitly, for instance by showing the value as unavailable, since substituting 0 could understate Claude Science usage.